**Scheduling a key change for a production workspace**

Allow as much as a day after you save before counting on your own key for a Claude Platform workspace that is already handling requests under the Enterprise Frontier Safeguards beta. Before making the change, check which features stop being available, since some are turned off, and accept that you can't undo it. All three points come with selecting a customer-managed key under the workspace's **Encryption key** setting in the Claude Console.